Priyanka's dashboard at an agricultural software firm always shows exactly 20 Claude API keys, even though her colleagues insist that the organization has a few hundred. She suspected a bug in her display code.

The number comes from the Claude API. On the List API Keys endpoint, `GET /v1/organizations/api_keys`, the optional query parameter `limit` sets how many items come back per page, and it defaults to 20. Allowed values range from 1 to 1000. Raising it lets her fetch a few hundred keys in one request:

```bash
curl "https://api.anthropic.com/v1/organizations/api_keys?limit=1000" \
    -H 'anthropic-version: 2026-10-21' \
    -H "Authorization: Bearer $ANTHROPIC_API_KEY"
```

Because 1000 is the maximum page size, a longer list needs further requests. The response's `has_more` field tells her whether more results exist in the requested direction.